**`desktopHome` in Claude Desktop on 3P**

`desktopHome` ("Desktop home") is an enum managed-configuration key for Claude Desktop on 3P (third-party deployments), available since 1.52386.0. It controls Unified Claude, a single view of chats and tasks, and it replaces Allow Chat, Advanced file analysis and Allow tasks. The value `standard` turns Unified Claude on. The value `off` turns it off, which leaves only Code, or nothing where Code is off. Whether Code is available is still decided by a separate key, `isClaudeCodeForDesktopEnabled`.